**How to adapt the NVIDIA OpenShell quickstart to your own agent**

The OpenShell quickstart in anthropics/claude-quickstarts runs the tool calls of each Claude Managed Agents session in a sandbox on your own machine. NVIDIA OpenShell, an open source runtime for agents, confines that sandbox to what `policy.yaml` allows. Moving from the demo agent to your own involves four steps.

1. **Install the agent's tools.** Add packages to the `Dockerfile`. Leave the `USER sandbox` line where it is, since OpenShell refuses to run a workload as root.

2. **Open the hosts it must reach.** Write one rule per host under `network_policies` in `policy.yaml`, with the narrowest `binaries` and the narrowest `access` or `rules` that work. This rule gives `curl` read-only access to one host:

```yaml
  example:
    name: example
    endpoints:
      - host: example.com
        port: 443
        protocol: rest
        enforcement: enforce
        access: read-only
    binaries:
      - path: /usr/bin/curl
```

   A rule matches a program or any of its parent processes. A rule for `/usr/local/bin/ant` therefore covers the agent's shell too.

3. **Grant filesystem paths.** List each one under `read_only` or `read_write`. Keep `/dev/ptmx` and `/dev/pts` writable, because without that every bash call fails.

4. **Apply what you edited.** After a `Dockerfile` change, restart `./start.sh`, which rebuilds the image, and then create a new session. After a `policy.yaml` change, create a new session: `on-work.sh`, the script that runs for each claimed work item, reads the file whenever it creates a sandbox. After editing the agent file, `agents/openshell-demo.md`, run the command below, which publishes a new agent version.

```sh
ant apply --yes .
```